`present_metrics` is a component of the merchant agent in anthropics/commerce-agents that builds metrics cards from real data. It joins each pick from one of four places: the snapshot, a queried series, a campaign or a recorded analysis. Anything else is dropped with a note, through `resolve_metrics` in `merchant_agent/enrichment.py`, so a card never carries a model-authored figure. Figures in the agent's text fall under a prompt rule, graded by eval cases: each must come from a tool result in the same conversation.